A practice manager notices that a colleague's library in the firm's portfolio analytics platform has gained several entries for the same household over a year of reviews. He wonders whether something is misfiring and whether these extras are clutter.

They come from the `/pre-meeting` skill in Anthropic's Claude for Financial Advisors plugin, which prepares client review documents, and the build-up is deliberate. When the skill builds a new portfolio so that risk analytics can run, that saved portfolio is the ground truth that the prep's figures were computed against. The skill reasons that the analytics platform (for example BlackRock Advisor Center) is not a system of record, and that its portfolios are point-in-time artifacts by design. One saved portfolio accumulating per prep is therefore intended behaviour in the skill's terms, "not mess to clean up."